On an air-gapped network, Claude Desktop on third-party (3P) has no way to contact its update feed. New versions reach the devices in an offline deployment by another route: the administrator pushes every new offline installer to the fleet through MDM, the organization's device management tooling. Automatic updating should therefore be switched off, which is done by giving `disableAutoUpdates` the value `true`.